**Q: I'm new to working with a biology team. What problem is Claude Science supposed to fix for them?**

Fragmentation, according to the foreword of Anthropic's Claude Science product guide. In a single day a biologist moves through literature, experiment design, data wrangling, analysis, figures, and writing. The tools for that work sit in many separate places: PubMed, Jupyter, R, a cluster terminal, scientific data renderers, spreadsheets, and more. Anthropic presents Claude Science, which is in beta, as its answer to this mismatch between a day's tasks and the scattered tools that support them, describing it as an application for every digital step of life science.